Out of habit from years of web work, Chen labels the page that his MCP server serves as plain `text/html`. The page is meant to appear as an interactive view in Claude, and a teammate asks whether that label is the right one.

It isn't. The view is an MCP App, interactive UI that an MCP server renders inside a Claude conversation, and an MCP App resource must have the MIME type `text/html;profile=mcp-app`. In the JavaScript MCP Apps SDK, `registerAppResource` sets this type, and the SDK exports the value as `RESOURCE_MIME_TYPE`, so Chen doesn't have to type the string himself:

```js
import { registerAppResource, RESOURCE_MIME_TYPE } from '@modelcontextprotocol/ext-apps/server';
const DICE_UI = 'ui://quickstart/dice';

registerAppResource(server, 'Dice view', DICE_UI, { description: 'Interactive view for roll_dice' }, async () => ({
  contents: [{
    uri: DICE_UI,
    mimeType: RESOURCE_MIME_TYPE,
    text: DICE_HTML,
  }],
}));
```

Here `DICE_HTML` is the string holding his page's markup.